**Writing one query builder for Claude tokens and Claude spend**

A helper that assembles filters, groupings, and a bucket width can serve token reports and spend reports without separate logic for those parts, because Claude Platform's Usage and Cost Analytics API (beta) accepts them identically at `/v1/organizations/analytics/usage` and `/v1/organizations/analytics/cost`. Two special cases belong in the helper's validation. It should allow `cost_type` and `token_type` only for the cost endpoint, and it should exclude those two when checking the five-dimension cap on `group_by[]`.